`sandbox_egress_restricted` is an error that the Anthropic Python SDK (anthropic-sdk-python) added to the Admin API in two steps. Version 2.7.0, released on 2026-11-09, added it to the Admin API write methods. Version 2.11.0, released on 2026-11-19, added it to the Admin API plugin methods.